Before adopting a starter project, a team lead at a robotics firm wants to know what it already handles and which class to open when her own camera preview needs changing.

The videosdk-linux-qt-quickstart template for the Zoom Video SDK, described in the Zoom plugin's video-sdk/linux skill, offers a Qt6/Qt5 cross-platform GUI. It renders video with QPainter and QImage and converts YUV to RGB following ITU-R BT.601. It also includes ALSA audio playback, selection of camera, mic and speaker, and a session management UI.

Five components carry the work:

- `QtMainWindow` is the main window with controls.
- `QtVideoWidget` displays video.
- `QtVideoRenderer` holds the rendering logic.
- `QtPreviewVideoHandler` handles the self video preview.
- `QtRemoteVideoHandler` handles remote video streams.

Her camera preview change starts in `QtPreviewVideoHandler`.